Requests to paths that begin with `/v1/organizations/claude_tag/` cover Claude Tag at the organization level, including Slack workspaces and bundles. These resources are beta, so Rust code that uses Anthropic's SDK, anthropic-sdk-rust, goes through `beta()` first and `organization()` second. A call passes its inputs in a params struct and is then awaited to get that method's result type. The accessor chain that leads to all of these resources is `client.beta().organization().claude_tag()`.

```rust
// params is a SlackWorkspaceListParams
// awaiting returns Page<BetaClaudeTagSlackWorkspace>
client.beta().organization().claude_tag().slack_workspaces().list(params).await
```